**I'm used to appending to a `messages` list and passing model, system prompt and history on every call. What do I hand to `send` on the SDK's message thread helper?**

Just the new message. With the Anthropic SDK helper for message threads (beta, Messages API), settings that apply to the whole conversation, such as `model`, `max_tokens`, `system` and `cache_control`, go in once, when you create the helper. In Python:

```python
import anthropic

client = anthropic.Anthropic()
thread = client.beta.messages.thread(
    model="claude-opus-5-6",
    max_tokens=16000,
    cache_control={"type": "ephemeral"},
    system="You are a support agent for Acme. Keep replies short.",
)
thread.send({"role": "user", "content": "Hi! I have a question about an order."})
thread.send({"role": "user", "content": "How long does standard shipping take?"})
```

The helper also drops `system` and `tools` from continue requests, the turns after the first. That matters because the API returns a 400 if a continue request includes either one.